Claude Platform on AWS lists 11 models for async tools in Claude Managed Agents, while the Claude API and Claude Models on Google Cloud (Anthropic managed) each list 14. Async tools are the beta feature that keeps a conversation going during tool calls. The Fable, Opus, Sonnet, and Haiku entries match on all three platforms. The gap of three comes entirely from the Mythos family: Claude Mythos 5, Claude Mythos 5.1, and Claude Mythos 5.2 are missing from the AWS list.